`CLAUDE_CODE_PROCESS_WRAPPER` (Claude Code v2.1.208 or later, ignored on Windows) and `processWrapper` (v2.1.210 or later) name the launcher script for Claude Code's own processes, and both accept an array form. A value that starts with `[` is read as a JSON string array, such as `["/opt/corp/launcher", "--profile", "cc"]`. In a settings file, write the array inside a JSON string and escape its quotes:

```json
{
  "processWrapper": "[\"/opt/corp/launcher\", \"--profile\", \"cc\"]"
}
```